A records clerk looks after a large store of files in Filevine, sorted into nested folders with notes alongside. He wants to check whether Claude has the means to search that material and move through its structure.

The Filevine API Connector, listed in the Claude marketplace, connects Claude to the Filevine API and includes these document, folder and note tools (the named operations it offers):

```
get_fv_app_DocumentSearch
get_fv_app_DocumentSeries
get_fv_app_Documents
get_fv_app_Documents_2
get_fv_app_Folders
get_fv_app_Folders_2
get_fv_app_Folders_children
get_fv_app_Folders_list
get_fv_app_Notes
```

Four carry document names, four carry folder names and one is for notes. By name, `get_fv_app_DocumentSearch` fits his search question, and `get_fv_app_Folders_children` and `get_fv_app_Folders_list` fit the question about structure. All nine begin with `get_`, and the connector respects the permissions of the connected user.